# A visible batch with nothing left to download

A developer who returns to a batch of Claude requests 30 days after creating it can see the batch but cannot download what it produced. The download window lasts 29 days and starts when the batch is created, not when processing finishes. Outputs that are needed for longer have to be retrieved inside that window, which is the results availability limit of the Message Batches API.